The API and Agent SDK let developers embed Claude into a sales platform or product, according to Anthropic's Claude for sales page. Developers can connect Claude to CRM, engagement, and conversation-intelligence workflows through MCP. They can run work in parallel by building specialized subagents for tasks like account enrichment, call scoring, and outreach drafting. Agents can run in sandboxed containers, with credential isolation, network controls, and audit logging supported by the SDK.